A weather-station dashboard agent saved a sensor vendor's secret key inside its setup note. The key is in the note right now, and the developer wants it out of both the current text and the history.

The note is a memory in a Claude Managed Agents memory store (beta), where each change creates an immutable version. Redact scrubs a historical version's content and is meant for leaked secrets, PII and user deletion requests. Order matters, because the head version of a live memory can't be redacted. Replace the head first, by writing a new version or deleting the memory, then redact the old one. In Python, `mem` is the memory and `version_id` identifies the version holding the key:

```python
client.beta.memory_stores.memories.update(
    memory_id=mem.id,
    memory_store_id=store.id,
    content="Sensor setup steps, key removed.",
)
client.beta.memory_stores.memory_versions.redact(
    version_id,
    memory_store_id=store.id,
)
```